A regional newspaper's sports desk and advertising desk both run agents, and neither desk should be able to use the other's API logins. The IT lead's plan is one server with two folders of secrets in AWS Secrets Manager.

That plan doesn't separate them on self-hosted Claude Managed Agents. With a `secret_store` section in its settings, the server writes each new vault credential's secret to the secret manager under one reserved name prefix. It works through a single identity, and that identity can read everything under the prefix.

Separation takes two deployments, one per desk. Each needs its own identity and its own prefix, or its own key vault on Azure Key Vault. The sports deployment might use:

```yaml
secret_store:
  type: aws_secrets_manager
  region: us-east-1
  prefix: cma-server/sports/
```

The advertising deployment then gets a different `prefix` and runs as a different identity.